Someone who wants product and user insights from Pendo while working with Claude needs a way to get product analytics and behavioral data into an AI environment. The Claude marketplace offers a connector for this purpose, and its name is simply Pendo. It can be found at claude.com/marketplace/plugins/pendo, where it is described as a connector for carrying that analytics and behavioral data to AI environments.